An answer in under a minute is one possible outcome when the incident commander agent meets the same three on-call pages again with its notebook memory store filled; the other is that it dispatches its investigators to re-check the notes. Either way it begins from what it recorded earlier. Those notes, with a version history naming the session that wrote them, are visible on the dashboard's Memory page. Anthropic describes this in Part 3 of the Ship Your First Managed Agent workshop.